A scheduled routine, or a task Claude begins by itself in a Slack channel, can draw only on shared connectors, meaning those an admin has attached to that channel. For this reason Anthropic recommends putting a tool on a shared connector when it supports unattended actions or when the whole channel depends on it. The underlying rule in Claude Tag is that a member's personal connectors never operate unattended.